More polished final videos, reached with less direction from the user, are the benefit Descript attributes to a model that handles taste well. Much of video editing comes down to taste, and users may describe it in vague, high-level terms. In Descript's experience, Claude models are better at turning such descriptions into concrete edits that align holistically with what the user intends. The claim comes from Aleks Mistratov, Descript's Head of AI Product, whose company shipped Claude Sonnet 4.5 and Claude Opus 4.6 in its Underlord agent in January 2026.